Amara is the Primary Owner of her marketing agency's Claude Team plan. A large campaign is coming, her staff will go beyond the plan's included limits, and finance wants to know how much discounted prepayment the agency can make this month and who is able to do it.

Claude usage bundles are the way to prepay: they are usage credits purchased ahead of time at a discount. On Team plans, Owners and Primary Owners can purchase up to $3000 worth of discounted bundles per month. Usage beyond this limit is billed at standard rates.

Amara, or a colleague with the Owner role, could reach the limit with three $1000 bundles at $700 each. The Team limit is higher than the $2000 monthly limit for individual Pro, Max and Ultra subscribers. Usage credits must be enabled before the purchase, which happens in Settings > Usage.